# Review: three proposed dynamic workflow prompts

A pull request adds three prompts that each request a Claude Code dynamic workflow, a JavaScript script written by Claude that spawns subagents and is executed by the `Workflow` tool.

```text
A. Use a workflow to summarize one short README.
B. Use a workflow: a researcher explores, a reviewer comments, then decide what to do next.
C. Use a workflow to check 300 claims against sources/. Double-check your findings.
```

**Prompt A: change to a single agent.** One short file fits in a context window, and nobody needs the summary independently verified. That description covers most tasks, and a single agent is the tool for them.

**Prompt B: change to subagents.** The job has two specialized workers, and the next step depends on what they find. Subagents fit when a lead agent should revise its plan while results come in.

**Prompt C: keep the workflow, rewrite the prompt.** "Double-check" is only an instruction. Describe a skeptic stage that follows the verifiers, so that it becomes part of the script. The plan is then enforced by code: control flow sequences the skeptic after verification, and Claude does not have to remember to do it.

**Cost comments on C.** State how much verification runs, for example a skeptic for confirmed verdicts only, and name the stages that could use a cheaper model, such as extraction. Verifying everything costs more than verifying nothing, and the prompt is where that amount is set. Record the cost of each run, which the Python Agent SDK reports as `total_cost_usd` on the result message. The structure handles hundreds of items, so confirm that the token budget covers 300.